A contractor for a furniture retailer has a JSON schema from an earlier API project and plans to paste it in as the input definition for a new tool on an existing TypeScript server. Before he does, he wants a checklist of what each tool registration needs.

The Node/TypeScript guide in Anthropic's mcp-builder skill, covering v1 of the MCP TypeScript SDK, lists its requirements for `registerTool`. Each tool should explicitly provide `title`, `description`, `inputSchema` and `annotations`. Zod schemas supply runtime input validation and type safety, and all parameters and return values are typed explicitly. The `inputSchema` must be a Zod schema object, not a JSON schema, so the contractor has to rewrite his definition in Zod. The guide's example builds one like this, shortened here:

```typescript
const UserSearchInputSchema = z.object({
  query: z.string()
    .min(2, "Query must be at least 2 characters")
}).strict();

type UserSearchInput = z.infer<typeof UserSearchInputSchema>;
```